In Claude Managed Agents, `user.tool_confirmation` carries an application's yes-or-no answer to a tool call that has paused for approval. The event is posted to `POST /v1/sessions/{id}/events`, and it either approves the call or denies it. Two situations produce such a pause. The first is `always_ask`. The second is `auto`, but only when the server reached no determination about the call. An application that relies on `auto` therefore still needs code that can send this event.